`/v1/agents/{id}` addresses a single agent in Claude Managed Agents, an agent being the persisted, versioned object that holds a model, system prompt, tools, MCP servers and skills. `GET` on that path reads the agent and `POST` on the same path updates it. The collection path, with no ID, handles creation and listing.

| Operation | Method | Path |
| --- | --- | --- |
| Create | `POST` | `/v1/agents` |
| List | `GET` | `/v1/agents` |
| Get | `GET` | `/v1/agents/{id}` |
| Update | `POST` | `/v1/agents/{id}` |